# Four Intake Lists Compared: Step 4 of `/legal-response`

The `/legal-response` skill in Anthropic's Legal Productivity Plugin drafts replies to common legal inquiries from templates. Its fourth step, Gather Specific Details, tells Claude to prompt the user for whatever is needed to customize the response. The list of details differs by inquiry type.

| Inquiry | Parties | Subject | Other details |
|---|---|---|---|
| Data subject request | Requester name and contact information | Type of request (access, deletion, correction, portability, opt-out); what data is involved | Applicable regulation (GDPR, CCPA, CPRA, other); response deadline |
| Discovery hold | Custodians (who needs to preserve); outside counsel contact | Matter name and reference number; scope of preservation (date range, data types, systems) | Effective date |
| Vendor question | Vendor name | Specific question being addressed | Reference agreement, if applicable; relevant contract provisions |
| NDA request | Requesting business team and contact; counterparty name | Purpose of the NDA | Mutual or unilateral; any special requirements |

Dates appear in two of the lists. A data subject request needs a deadline for the reply, while a discovery hold (a litigation hold) needs an effective date and a date range for what must be preserved. The data subject request list is the only one that names an applicable regulation, and the hold list is the only one that asks for outside counsel.

The vendor list is the shortest, at four items. It points Claude toward contract material, and the reference agreement is collected only where one applies. The list for a non-disclosure agreement (NDA) names two parties, the business team that is asking and the counterparty.

The skill does not provide legal advice, and it says that qualified legal professionals should review its drafts before they are sent.